**Q: Which regulations does Anthropic say line up with Zero Trust for agents? And does it expect companies to hold off deploying because of them?**

Five are named in Anthropic's guide "Zero Trust for AI Agents": HIPAA, FINRA, GDPR, FedRAMP, and the EU AI Act. For regulated industries, the guide says, these already impose requirements that align with Zero Trust, the approach of verifying every agent action, granting minimum necessary permissions and containing damage from compromise. On the second question, the guide describes no pause. It says adoption deadlines are approaching, and that competitive pressure means agent deployments aren't slowing down.